**Total beginner here. The small business AI Fluency course teaches all the basics in depth, so I can skip the other one, right?**

That overstates what it covers. "AI Fluency for small businesses" on Claude Academy goes over the foundational AI Fluency concepts only lightly. It does define AI Fluency and introduce the 4D Framework (Delegation, Description, Discernment, and Diligence), but for a deeper understanding you should complete "AI Fluency: Framework & Foundations" before beginning the small business curriculum. The small business course builds on that earlier course and adapts it to small business work.